**`server.py` wire format in the Claude Cookbook hosting notebook**

`server.py`, the HTTP server for the Python Claude Agent SDK agent in the Claude Cookbook notebook "Hosting your agent", streams raw SDK message types straight to callers. The wire format, meaning the shape of the data that clients receive, is therefore whatever the SDK's own messages look like. That is acceptable for a cookbook example. A real API should define its own stable wire format so that moving to a new SDK version does not break clients.